Three stored secrets in a marketing agency's setup are labelled "key", "key new" and "test", and the account manager who inherited them keeps a spreadsheet to remember which service each belongs to. Better labels would replace the spreadsheet. Each of these is a Claude Tag Bundle credential, a secret that a Bundle holds for an outside service, and the Claude API's beta Update Bundle Credential endpoint accepts an optional `display_name`. The name must be a single line of up to 255 characters, so multi-line notes do not belong in it.

She sends `POST /v1/organizations/claude_tag/bundles/{bundle_id}/credentials/{credential_id}` with this body:

```json
{
  "display_name": "Newsletter platform API (production)"
}
```

Fields left out of the request stay unchanged, and the credential keeps its identifier.